Cache-breakpoint token counts are the basis on which the Claude API bills cached tokens, and they can differ from what an eval harness records. The winner of a measured frontier-hard cost search showed -46% versus its own model at high effort and -43% versus the old-model baseline, both taken from the harness's token ledger. Re-pricing both arms on the API's basis trims the reductions by a few points, to about -40% on the baseline comparison. Either accounting compares the arms like-for-like.